**Why is the agent still carrying a file it finished with?**

A data engineer watches her Claude API agent read a large schema file early in a session. Many turns later the input-token count still includes it, although the agent moved on long ago.

Each tool result is appended to the conversation as a `tool_result` block, and that block counts toward the input-token budget on every subsequent turn, even after the agent has processed its content. Every new file read adds to the pile.

For re-callable tools such as file reads, API queries and search, carrying the verbatim result forward is often unnecessary, because the agent can call the tool again if it needs the content. Tool-result clearing addresses this. The Claude API offers it as the `clear_tool_uses_20250919` context edit, which replaces old `tool_result` blocks with a short placeholder.